**Red flags at 0–13 days**

A contract whose cancel-by window falls in 0–13 days is escalated with a red flag, as part of a post listing everything coming up over the next 90 days. The list is drawn from the renewal register and arrives every Monday under the default weekly cadence. The agent behind it is renewal-watcher, one of the scheduled agents in Anthropic's claude-for-legal Commercial Counsel plugin (`commercial-legal`).